# Worked Example: Pricing Claude Tag with a One-Channel Pilot

Priya is an Owner in a Claude organization on the Team plan. Her finance lead asks what Claude Tag, the product that puts Claude in Slack, will cost per person. Priya explains that adding Claude to Slack carries no per-seat charge. Channel, thread, and group DM work is billed by usage against a usage balance, an amount in the company's billing currency that she funds as an Owner. To get a real figure, she runs a pilot.

**Choosing the task.** She picks `#it-requests`, an intake channel. Claude can triage it by answering what it can, flagging duplicates, and routing everything else. Triage needs only Slack content, so the pilot does not wait on any connection to an outside service.

**Setting up.** Claude isn't in the channel yet, and setup is an Owner's job, so Priya does it herself. She sends `@Claude connect` in Slack, receives a pairing code, and types it into the setup page. She then sets a monthly spend limit, adds Claude to `#it-requests`, and launches.

**Running it.** Marco, a designer, asks whether tagging Claude will be charged to him. It won't be. Anyone in a channel that Claude is in can hand it work, and that work bills to the organization, not to the person who asked.

**Reading the result.** As the pilot runs, Priya opens https://claude.ai/admin-settings/usage/claude-tag. The per-channel breakdown on that page shows what `#it-requests` has used, and she takes that number to the finance lead.